Jay Martin, Marketing and Communications Manager at Montgomery County Food Bank, gave staff a rule for choosing between two Claude models, as reported in the food bank's Claude customer case study. He told them to use Claude Opus 5.5 when they don't know the answer to what they're asking. Claude Sonnet 5.5 was his recommendation for cases where they already know how the result should look and want Claude to be the workhorse.